**Q: Surely a member's personal plugins vanish when we remove them from Claude Enterprise, or at the latest when the account is deleted?**

Neither event is something to count on. Removing a member from the organization leaves their plugins in place: they stay in the Plugins API inventory under that member's `user_id`. They can also stay after the account itself has been deleted. To clean up deliberately, find them with the `owner_user_id` filter, read their details and download their files if you want to review the content, then remove them with `DELETE /v1/organizations/plugins/{plugin_id}`. Deletion through the API works for a member-owned plugin only when its marketplace is `manual`; plugins synchronized from a Git repository cannot be deleted this way.